**Q: I'm scripting our Claude API federation setup. Can I create the federation rule first and add the issuer and service account afterwards? I assumed the IDs weren't checked until someone uses the rule.**

That order fails, because the references are checked at creation. When you call `POST /v1/organizations/federation_rules`, two things must already exist in the same organization as the rule: the federation issuer named by `issuer_id`, whose tokens the rule accepts, and the target service account named by `target.service_account_id`, which minted tokens act as. An invalid reference is rejected with a 400 error. The workspace reference in the request is validated too. Have your script set up the issuer and the service account first, and create the rule once both are in place.